**Worked Example: An Onboarding Series With No Tools Connected**

Suppose a marketer using Anthropic's Marketing plugin runs `/email-sequence` and asks for an onboarding series to activate new users. No email platform, marketing automation tool or CRM (customer relationship management system) is connected. The plugin's email-sequence skill shapes the response as follows.

**Structure.** Claude starts from the onboarding template of 5-7 emails over 14-21 days. The series opens with a welcome that sets expectations, then a quick win that demonstrates value. A core feature deep dive comes next, followed by an advanced feature or integration. Social proof and community, a check-in with a feedback request, and an upgrade prompt or next steps complete the arc.

**Targets.** The skill's onboarding benchmarks are a 50-70% open rate, a 10-20% click-through rate, a 15-30% conversion rate and an unsubscribe rate under 0.5%. Had the marketer asked for lead nurture, the figures would be 20-30% opens, 3-7% click-through, 2-5% conversion and under 0.5% unsubscribes.

**Testing.** Claude is told to recommend 2-3 A/B tests, drawn from subject lines, call-to-action (CTA) text, send time or email length. The suggestions state what to test, how to split and how to measure the winner.

**Delivery.** Because nothing is connected, all email content is to arrive in copy-paste-ready format. It comes with a setup checklist that can be followed in any email platform:

1. Create the automation or flow.
2. Set the enrollment trigger.
3. Add each email with the specified delays.
4. Configure branching and exit conditions.
5. Set up tracking for the recommended metrics.